**Risk as Something to Measure: the Risk Assessment and Assumption Analysis Skill**

Anthropic's knowledge-work-plugins repository on GitHub includes a Bio-Research plugin for early-stage life sciences R&D. One of its skills, scientific-problem-selection, is divided into numbered parts, and Skill 2 is called Risk Assessment and Assumption Analysis. It picks up directly from the Problem Ideation Document produced in Skill 1 and helps scientists systematically identify, quantify and manage project risk by analyzing the assumptions a project rests on.

The skill states its core principle in five words: "Don't avoid risk; befriend it." Eliminating risk is not the aim, because projects with no risk tend to be incremental. The aim is to name the risk, put a number on it, and work steadily to chip away at it.

Behind this sits a two-axis evaluation, which the skill calls the most important concept in problem choice. The X-axis is likelihood of success, and the Y-axis is impact if successful. Skill 2 concentrates on the X-axis and uses systematic risk analysis to help a scientist move a project rightward, toward a greater chance of working.

Befriending risk does not mean accepting any amount of it. The skill regards a project as problematic when it carries a high-risk assumption that won't read out, meaning its validity won't be known, for more than 2 years. A project that needs multiple miracles to succeed should be avoided or refined. The skill also describes a human tendency that works against honest assessment: people stay in a safe local space, work laterally, and put off facing existential risks, "like an ostrich burying its head in the sand." Its stated purpose is to help users face risk head-on.